A release engineer at a travel agency has improved the company's booking add-on and wants the new files in colleagues' hands. She also wants to know whether uploading is enough to make them live.

In the beta organization Plugins API on the Claude platform, Create Plugin Version adds a version to an organization-owned Plugin by uploading that new version's files:

```
POST /v1/organizations/plugins/{plugin_id}/versions
```

The uploaded version becomes the one served to members, with one exception: if the Plugin's served version has been pinned, the upload is stored and members keep getting the pinned version. Pinning happens when someone uses Update Plugin (`POST /v1/organizations/plugins/{plugin_id}`) to choose a served version, for instance during a rollback. If her upload does not reach members, an earlier pin is the thing to check.